**Starting an eval suite for a Claude Code plugin**

To give a plugin its first set of eval cases, change into its root folder, the one containing the skill's `SKILL.md` or `.claude-plugin/plugin.json`. New cases land in the directory named by `experimental.evals` in the manifest, or in `evals` if none is named. Scaffolding somewhere else on purpose takes `--eval-dir` with a directory under the current one. The command that builds the suite, supported from v2.1.269, is:

```bash
claude plugin eval init
```